**`s3_access_denied_error`**

`s3_access_denied_error` is the `type` of `BetaManagedAgentsS3AccessDeniedErrorObject`, an error delivered in a `session.error` event by the beta Managed Agents API on Amazon Bedrock. It has two possible causes: S3 refused the sandbox's execution role, or the bucket is not owned by the account that created the session. Until the sandbox starts successfully, no tool runs in it. The `path` field gives the `mount_path` of the failed entry and is null when that entry could not be identified.